An architect wants agent conversation history to outlast the containers that produced it, but she doesn't want each conversation tied to a disk in a single zone.

The Kubernetes tier of the Claude Agent SDK hosting cookbook lists two routes to durable sessions. Mounting a PersistentVolumeClaim has the one-zone coupling she is avoiding. The second route is to mirror `/data`, the directory where `server.py` writes transcripts, to external storage with the SDK's `SessionStore`.

The order of writes is defined. The local-disk write still happens first, and the store is a mirror of it. A `mirror_error` is non-fatal.

This is the approach described in the "Making it production-ready" section of the cookbook's notebook. It isn't ready to switch on, though: it needs a small hook in `server.py` that the cookbook doesn't yet include, so her team would have to add that hook.